The fallback credit token, returned with a refusal so that a Messages API retry on another Claude model costs less, is bound to your caller identity on two platform families: Amazon Bedrock, including bedrock-runtime, and Claude Models on Google Cloud (Google managed). Workspaces don't exist on those platforms, so the identity making the call is what the token is tied to. Fallback credit is in beta on both.